**Claude Code v2.1.265 and v2.1.273 for path refusals**

Two upgrades address cases of Claude Code's refusal to read, write or search a path it can't confirm still leads to the approved location. Version v2.1.265 or later is the one to install when the refusal hits every file while Claude Code runs on Windows inside an AppContainer or restricted-token sandbox. Version v2.1.273 or later applies to macOS read refusals for a file nothing is rewriting, such as a screenshot dragged into the prompt.